Helen administers Claude for an architecture firm and has been asked to switch off spoken conversations for everyone. She worries about the designers who speak their prompts instead of typing them.

On Team and Enterprise plans, an Owner or Primary Owner can turn off Claude's voice mode, the two-way spoken conversation feature, for the whole organization. Provided Helen holds one of those roles, she does it in Organization settings > Capabilities. The setting reaches beyond chat, because it also disables voice calls in Claude Code, so the firm's developers deserve a heads-up. The designers are unaffected: dictation, which converts speech into prompt text, stays on, and read aloud remains available as well.